**Q: Our team uses Sonnet for some jobs and Haiku for others, and now I'd like both to return JSON that fits a schema. Which versions can do that?**

Both families have models that support structured outputs, the Claude feature that makes a response follow a JSON schema sent with the request. On the Sonnet side there are four supported IDs: `claude-sonnet-5-6`, `claude-sonnet-5-5`, `claude-sonnet-5` and `claude-sonnet-4-6`. For Haiku there are two: `claude-haiku-5-5` and `claude-haiku-4-5-20251001`. The second Haiku ID carries the date suffix `20251001`, so copy it in full. If you work in the Anthropic Python SDK, pass any of these six IDs as `model` to `client.messages.parse()`, with a Pydantic `BaseModel` class as `output_format`.